**Managing Claude Code plugins with or without the menu**

*Question:* Do I have to go through a menu every time I manage plugins? And is a freshly installed plugin live right away?

*Answer:* The menu is optional. `/plugin` with no argument opens the plugin menu in Claude Code, while `/plugin [subcommand]` acts directly. Subcommands include `list`, `install`, `enable`, and `disable`:

```
/plugin list
```

On activation, don't assume either way. Claude Code can activate a plugin during the install, and the install summary reports the outcome. It says either that the plugin was activated or that you need to run `/reload-plugins`, the command that applies pending plugin changes without a restart.